Deprecation of `org:billing_attribution` doesn't by itself halt billing for customers who approved only that scope. In Linked billing, a beta feature of Claude Platform OAuth, the app goes on billing them as its operator service account, which is the only way available because they have no token of their own. Billing stops when the customer's connection ends or when the app turns off operator-only authentication.